**How do I give Claude a preferred pattern without locking it in?**

*For our reporting Skill we have a usual way of doing things, but format and charts vary per request. An exact script feels too rigid, and prose feels too loose.*

Use medium freedom, the middle of the three levels of specificity for Agent Skill instructions. It takes the form of pseudocode or scripts with parameters. It fits when a preferred pattern exists, some variation is acceptable, and configuration affects behavior. A Python template works well:

````markdown
## Generate report

Use this template and customize as needed:

```python
def generate_report(data, format="markdown", include_charts=True):
    # Process data
    # Generate output in specified format
    # Optionally include visualizations
```
````

The function fixes the overall shape, while `format` and `include_charts` mark what can change.